At a trade association, Yuki is building a research assistant in C#. She planned to write separate helpers for pulling web pages, editing draft files and running small calculations, and to flatten lookup results into plain strings. The Anthropic C# SDK has covered these areas since version 0.1.0 (2025-10-27). That release added support for three tools: `text_editor_20250728` for text editing, `web_fetch_20250910` for fetching from the web, and `code-execution-2025-08-26` for executing code. It also added support for Search Result Content Blocks, a content type for search results, and for Documents in tool results, the data returned from a tool call. Yuki should use those identifiers exactly, noting that the first two have underscores and the third has hyphens. Version 12.0.0 (2025-12-10) listed all five items again.